**Does the grader model in my eval count as separate from the app? Production runs Claude on Foundry, and I planned to wire the grading calls up however was quickest.**

Judge calls, the model calls your runner makes to grade outputs, follow the same rule as all other runner code: they must use the client class and model-ID format of the provider that the app calls. For you, that means Foundry's client class and Foundry's model-ID format, for both running cases and judging them.

The rule holds whichever provider is in play: the first-party Anthropic API, Claude Platform on AWS, Amazon Bedrock, Vertex AI or Foundry. Confirm the provider by reading the flow's entry point, the function, endpoint or script under evaluation, before writing any runner code.